A podcast-production company parses its agent's events with a strict schema. Any policy name or reason outside a hard-coded list throws an error and stops the whole event loop.

Clients of Claude Managed Agents should be more forgiving in two places. Tool-use events can carry `evaluation.type`, which names the permission policy behind an outcome, with values such as `always_allow`, `always_ask` and `auto`. Under `auto`, `ask` and `deny` outcomes also carry a `reason_code`, such as `high_risk` or `indeterminate`. Write the client to tolerate a value in either field that it does not recognize.

For the podcast team, this means parsing both fields as open strings and adding a default branch. That branch can log the unfamiliar value and carry on, using the top-level `evaluated_permission` (`"allow"`, `"ask"` or `"deny"`) where present to see the outcome of the permission check.